When a proxy that inspects TLS sits in front of Anthropic-managed git on a Claude Code self-hosted runner, setting `GIT_SSL_NO_VERIFY` may no longer be enough. The fix is to point `GIT_SSL_CAINFO` at the proxy's CA file. Operators whose wrapper is meant to replace the server's prompt need the `-file` form of the flag, since plain `--system-prompt` or `--append-system-prompt` text only adds to it. Both are breaking changes from 2.1.283 that were written up in the notes for Claude Code 2.1.345.